**How do I know when a Claude Duet conversation has new messages?**

Not from `updated_at`. A Claude Duet session can gain messages while that timestamp stays the same, so an unchanged value doesn't mean an unchanged transcript. Refetch the transcript periodically.

Claude Duet sessions are in beta on the Compliance API's remote session endpoints, for Claude Enterprise organizations. Pick them out by `product_surface` `claude_duet`, then call the messages endpoint for each one with a Compliance Access Key that has the `read:compliance_user_data` scope:

```bash
curl --fail-with-body -sS \
  "https://api.anthropic.com/v1/compliance/apps/sessions/remote/$SESSION_ID/messages" \
  -H "x-api-key: $ANTHROPIC_COMPLIANCE_ACCESS_KEY" \
  -H "anthropic-version: 2026-10-21"
```

`SESSION_ID` is the session's `id`. Messages come oldest first by default, and you should follow `next_page` until it is `null` on each refetch.